A research director once forwarded a slide whose text ran off the edge of a table, and she now asks what checks happen before a deal recap reaches her. The S&P Global funding-digest skill in the anthropics/financial-services repository sets out four. Content QA verifies text, numbers, company names, valuation figures and deal links with `python -m markitdown deal-flow-digest.pptx`. Visual QA turns the slide into an image:

```bash
python /mnt/skills/public/pptx/scripts/office/soffice.py --headless --convert-to pdf deal-flow-digest.pptx
pdftoppm -jpeg -r 200 deal-flow-digest.pdf slide
```

Claude inspects that image for overlapping elements, text overflow, alignment issues, low-contrast text, logo sizing problems and visible deal link text. Link QA confirms that the Capital IQ URLs are correctly formatted with the right transaction IDs. The fourth step requires at least one fix-and-verify cycle before the slide is declared done.